# Reference card: Claude Fable 5 and Claude Fable 5.2 side by side

The two models match in API surface, context window and output limits, tokenizer and always-on adaptive thinking. The table covers selected points where they differ.

| | Claude Fable 5 | Claude Fable 5.2 |
|---|---|---|
| Model name | `claude-fable-5` | `claude-fable-5-2` |
| Input, per million tokens | $10 USD | $8 USD |
| Output, per million tokens | $50 USD | $40 USD |
| Prompt cache reads, per million tokens | $1 USD | $0.20 USD |
| Priority Tier | Supported | Not supported |
| Rate limit | Shared with Claude Fable 5.1 | Its own |
| `computer_20251124` tool | Accepted with its beta header | 400 error, except on Amazon Bedrock |
| Advisors accepted as executor | Claude Fable 5 and Claude Opus 5.5, among others | Claude Fable 5.2 or Claude Mythos 5.2 only |

**Capacity rows.** Because the newer model's rate limit stands alone, check it before production traffic shifts. A Priority Tier commitment does not extend to Claude Fable 5.2, so organizations that have one plan capacity separately.

**Computer use row.** Outside Amazon Bedrock, a Claude Fable 5.2 request declares the `computer_toolset_20260801` toolset in place of the older tool. The agent loop, your code that handles the tool calls, needs updating for the toolset too.

**Advisor row.** The advisor tool is in beta. It pairs an executor, the model handling the request, with a second model that advises it. Any advisor other than the two listed produces a 400 error under a Claude Fable 5.2 executor, so change the advisor's `model` to `claude-fable-5-2` or `claude-mythos-5-2` together with the executor's.